A telecom engineer built an Amazon S3 bucket and KMS key with custom scripts, clicked **Test setup** in the Claude Console's **Connect storage** dialog, and saw it pass. He is about to close the ticket as fully verified.

For customer-owned storage in Enterprise Frontier Safeguards (beta), which keeps a workspace's Sealed Safety Data in your own bucket, a pass leaves three areas unchecked:

- **Bucket policy:** the test checks only the two statements that refuse other setups' roles, and skips the rest.
- **S3 Inventory configurations:** the test doesn't check them.
- **KMS key:** the test only confirms that Anthropic can use the key through Amazon S3. It doesn't check the key's policy or settings such as rotation.

Before closing the ticket, he compares each of these by hand with the CloudFormation template from the dialog's **Create in AWS** step.